TypeScript may complain when a React or Next.js component imports the CSS file of the Zoom Video SDK UI Toolkit inline. If that happens, the `ui-toolkit/web` skill in the partner-built Zoom plugin for Claude offers two ways out. One moves the import out of the component and into a global entrypoint, for instance the Next.js layout or `_app`. The other configures the app to accept CSS imports, for example with this global declaration:

```typescript
declare module "*.css";
```